**Worked example: testing a Claude apps gateway end to end on one machine**

Priya has a Claude apps gateway, the self-hosted sign-in service for Claude Code, running under Docker Compose with Postgres and an Amazon Bedrock upstream. There is no ingress yet, and she wants to see a prompt answered before deploying. Both the gateway and her Claude Code client are on v2.1.195 or later, as required.

She first points the gateway at localhost in `gateway.yaml` and restarts it, because the browser sign-in links come from `public_url`:

```yaml
listen:
  host: 0.0.0.0
  port: 8080
  public_url: http://localhost:8080
```

In her identity provider, she adds `http://localhost:8080/oauth/callback` as a second redirect URI on the gateway's OAuth client. Her two command-line checks use the same local origin:

```bash
curl -s http://localhost:8080/.well-known/oauth-authorization-server | jq
curl -s -X POST http://localhost:8080/oauth/device_authorization | jq
```

Both respond, and opening the returned `verification_uri_complete` link ends in a signed-in confirmation.

Next she logs in as a developer would. Three keys go into the machine's managed settings file, with `forceLoginGatewayUrl` equal to the gateway's `public_url`:

```json
{
  "forceLoginMethod": "gateway",
  "forceLoginGatewayUrl": "http://localhost:8080",
  "parentSettingsBehavior": "merge"
}
```

The plain `http://` origin is accepted at `/login` only because the host is loopback (`localhost`, `127.0.0.1`, or `::1`); a shared gateway needs `https://`. In a Claude Code session on that machine she runs `/login`, presses Enter on the **Cloud gateway** screen, and finishes the browser sign-in.

One test remains. Instance credentials for Amazon Bedrock and for Google Cloud's Agent Platform resolve on the first request, so Priya sends a prompt to test the upstream.